The tool use flow on Amazon Bedrock is the exchange between your server and Claude, and its code pieces appear in a fixed order. The JSON schema, which describes the tool to Claude, comes first. The ToolUse part, Claude's request to run the tool, follows. Third is the tool function, the code you wrote that does the work. The ToolResult part, which carries the output back to Claude, is last.